**Defaults, not menus (Agent Skills)**

"Provide defaults, not menus" is the Agent Skills guideline for cases where multiple tools or approaches could work. The skill picks one default and mentions alternatives briefly, rather than presenting them all as equal options. In a PDF skill for Python, a list of four libraries becomes one clear default with an escape hatch for scanned documents:

````markdown
<!-- Too many options -->
You can use pypdf, pdfplumber, PyMuPDF, or pdf2image...

<!-- Clear default with escape hatch -->
Use pdfplumber for text extraction:

```python
import pdfplumber
```

For scanned PDFs requiring OCR, use pdf2image with pytesseract instead.
````